**Q: I've got Claude Code Action running on our pull requests, but the results are a bit hit and miss. Does Anthropic give any general advice for getting better output?**

The Claude Code Action solutions guide, `docs/solutions.md` in the `anthropics/claude-code-action` repository, gives five best practices that apply to all of its solutions:

1. Be specific in your prompts.
2. Include the expected output format.
3. Set clear success criteria.
4. Provide context about the repository.
5. Use inline comments for code-specific feedback.

The guide's security review workflow shows the first two in use. Its prompt names the individual checks to perform, such as SQL injection and hardcoded secrets, and tells Claude to rate severity as CRITICAL, HIGH, MEDIUM, LOW, or NONE.